An engineering director, Yusuf, has forty repositories and approval to automate pull request review, fixes, and sign-off tracking. His first plan is to switch everything on everywhere on Monday morning.

Claude Ship, the set of GitHub pull request agents on Team and Enterprise plans, is meant to be rolled out more gradually. Turn on one agent at a time, in one repository, in this order:

1. Code Review, which finds problems and is generally available.
2. PR Steward, which pushes fixes and is in public beta. Set the repository to **Manual (@claude steward)** at first.
3. Claude Approvals, which checks pull requests against your policy and is in public beta. Start in observe mode, where the check reports what the policy would decide; this mode is billed.

Yusuf works from **Organization settings > Claude Ship** and needs an Owner role or the Claude Ship Admin permission.